Scholar Gateway (Beta), the Wiley connector that supplies Claude with snippets of scientific papers, is connected by an individual Claude user in three steps:

1. Go to Settings > Connectors.
2. Click "Connect".
3. Follow the instructions to authenticate with a Wiley account.

A Wiley subscription is required: existing journal subscribers upgrade after a trial period, and new subscribers subscribe subject to a trial period.